**Building a command as a string**

During code review, Hassan finds a line in a teammate's launch script that assembles a logging command as text and runs it with `sh -c`. The teammate pasted the Slack link into the text with quotes around it and believes that makes it safe.

The script is the wrapper for a Claude Code self-hosted environment (public beta on Team and Enterprise plans), which the runner starts in place of the Claude Code binary. Values from the runner can contain characters that a shell acts on. For that reason, a wrapper or `command` hook should never substitute such a value into a string run by `eval` or `sh -c`, and surrounding quotes don't change that. The string should name the variable and let the inner shell expand it:

```bash
# Avoid: the value is pasted into the string
sh -c "echo '${CLAUDE_CODE_REMOTE_SLACK_THREAD_URL:-}'"

# Use: the string references the variable
sh -c 'echo "${CLAUDE_CODE_REMOTE_SLACK_THREAD_URL:-}"'
```